Must the date in a tool's caller list match the date of the code execution tool declared in the same Claude API request? For the January and May 2026 versions it need not. A request using `code_execution_20260521` works with a tool that names the earlier version as its caller, and a request using `code_execution_20260120` works with a tool that names the later one. The reason is that `allowed_callers`, the array restricting who can call a tool, treats `"code_execution_20260120"` and `"code_execution_20260521"` as interchangeable values.